`client_id` in Claude's Enterprise Managed Auth token request identifies the client that Claude is registered under. For a Client ID Metadata Document, the value is the document's URL. If that client has a secret or key, your authorization server should require it on this request. For a client secret, accept `client_secret_post`, because Claude sends the secret in the request body. Enterprise Managed Auth is available on Claude Team and Enterprise plans and connects users to an MCP connector without OAuth consent.